**Q: We call Claude with InvokeModel on `bedrock-runtime`. I've been adding an `anthropic-beta` header for betas. Is that the right mechanism?**

Not on that offering. With Amazon Bedrock's `bedrock-runtime`, beta features are enabled through the `anthropic_beta` field (note the underscore) in the InvokeModel request body, and the ones available are those Amazon Bedrock supports. The hyphenated `anthropic-beta` header is what `bedrock-mantle` and Claude Platform on AWS use.

While you're reviewing the setup, the other details for `bedrock-runtime` are these. Its API surface is Bedrock Converse / InvokeModel, and its base URL is `bedrock-runtime.{region}.amazonaws.com`. The client is `AnthropicBedrock` or the Bedrock SDK, and authentication is AWS IAM (SigV4) or an Amazon Bedrock API key.